Upfront testing lengthens the wait between a user's request and their first view of the finished artifact. For that reason, Claude is advised as a general rule to present the artifact first and to test it afterward, in cases where the user asks or problems appear. This ordering comes from the web-artifacts-builder skill, which Anthropic publishes in the anthropics/skills GitHub repository for building complex claude.ai HTML artifacts.